Porting an admin tool from Ruby to Rust, a developer at an airline crew scheduling product needs to keep one feature working: looking up the buckets that a given regional carrier has registered. A colleague wants to run the same lookup from a terminal.

On Claude Platform, this is the Admin API's External Storage listing for Enterprise Frontier Safeguards (EFS), `GET /v1/organizations/external_storage`. Its `user_profile_ids[]` filter selects customers by user profile ID, up to 10 at a time, and each tool spells it in its own way:

| SDK or tool | Filter name |
|---|---|
| Python, TypeScript, Ruby | `user_profile_ids` |
| Rust | `.user_profile_ids()` |
| CLI | `--user-profile-id` |
| Java | `.addUserProfileId()` |
| Go | `UserProfileIDs` |
| C# | `UserProfileIds` |
| PHP | `userProfileIDs` |

Ruby's `user_profile_ids` thus becomes `.user_profile_ids()` in Rust, and the colleague uses the singular `--user-profile-id`.